**Getting back to an old conversation in an archived project**

A Claude user who needs a chat from a project they archived earlier can still reach it, because those conversations remain available after archiving. One place to look is the end of the main projects list, where such projects are placed. Another is claude.ai/projects, the Projects page, which has a dedicated archived projects tab.